**A redirect URI that is absent, mistyped, or on the wrong platform**

Redirect URIs for the Claude for Government Microsoft 365 connector belong under **Mobile and desktop applications** in the Microsoft Entra app registration. If an administrator leaves one out, types a different value, or places it under the **Web** platform, a member's sign-in from Claude Desktop fails with `AADSTS50011`. Reading the error text shows which URI Claude Desktop sent, so the administrator knows which entry to add or fix on the **Mobile and desktop applications** platform.